# Troubleshooting hosts for Claude Desktop SSH remote sessions

In an SSH remote session, Claude Desktop runs the Claude Code engine on a remote machine, the host. The following problems trace back to how that host is set up.

**Claude Desktop refuses to connect.** One cause is the key exchange. Claude Desktop refuses most servers whose only key exchanges are `diffie-hellman-*`, and both the host and any jump host must offer `ecdh-sha2-nistp521`. Test each one from a device's terminal, adding `-p <port>` for a port other than 22:

```
ssh -S none -o KexAlgorithms=ecdh-sha2-nistp521 <host>
```

If the output includes `no matching key exchange method found`, put `ecdh-sha2-nistp521` in that server's `KexAlgorithms` setting, then reload the SSH server.

**The engine stops when the connection to a Windows host drops.** Check which SSH server the host runs. With servers other than Microsoft's OpenSSH Server, the Claude Code engine doesn't survive a dropped connection. Switch the host to Microsoft's OpenSSH Server.

**A project on a Mac can't be reached.** When users connect through Remote Login, macOS closes Desktop, Documents, and Downloads to SSH sessions. Move the project elsewhere, or have the host's administrator give all remote users full disk access.

**An endpoint security tool reports a write to `/proc/self/mem`.** With Claude Desktop 19.28495.1 or later and Claude Code 2.1.345 or later, Claude Code on a Linux host or in WSL can write to its own `/proc/self/mem` at startup. The purpose is to clear the inference credential from its environment. Some tools report the write, and the session still starts if a tool refuses it.